**Q: The `detect-breaking-changes` job passed on my anthropic-sdk-rust PR. Does that mean I haven't broken anything?**

It doesn't. According to the repository's CLAUDE.md, where CI runs `detect-breaking-changes`, the job checks the generated tests from a base against your branch. It misses most breaks in hand-written API, and it misses all changed defaults and newly rejected inputs, so you have to call those out yourself. The base is the `breaking-change-baseline` tag when the repository has one, and `main` otherwise, apart from special cases for a separate next-release branch or a `breaking-change-baseline-<name>` tag on one of the branch's own commits. With neither a tag nor `main`, the job skips.